**Q: I saw something called Ramp Data in the Claude marketplace. What is it, and where does the data come from?**

Ramp Data is a plugin listed in the Claude marketplace for searching and analyzing Ramp spend across 50,000+ businesses. It works through the Ramp Data MCP, which gives Claude users access to Ramp Data. According to the listing, that data comes from billions of dollars in real corporate spend across those 50,000+ businesses. The listing's own one-line summary reads "Search and analyze Ramp spend across 50,000+ businesses," and the page includes an "Add to Claude" link.